**Fields of `BetaManagedAgentsDeployment`**

`BetaManagedAgentsDeployment` is the object that the beta Claude API returns from Archive Deployment (`POST /v1/deployments/{deployment_id}/archive`). It describes a Claude Managed Agents deployment, a configured instance of an agent. Anthropic's example response has these top-level fields: `id`, `agent`, `archived_at`, `async_tools`, `created_at`, `description`, `environment_id`, `initial_events`, `metadata`, `name`, `paused_reason`, `resources`, `schedule`, `status`, `type`, `updated_at`, `vault_ids` and `budget`. The value of `type` is `"deployment"`.